A project in the new projects experience takes its sessions with it when deleted. If a user deletes the project, the sessions of its conversation and threads are deleted too. If a Claude Enterprise organization deletes such a project through the Compliance API, the project's remote sessions are deleted as part of that action.